Clear policies against using feedback for model training, restricted access to user session data, and limited retention periods for sensitive information are among the protections Anthropic says it has put in place for user data. Anthropic makes this statement in the README for Claude Code, its agentic coding tool. The full details are in two documents: the Commercial Terms of Service (https://www.anthropic.com/legal/commercial-terms) and the Privacy Policy (https://www.anthropic.com/legal/privacy).